**How often does a new MCP spec come out? I maintain a server and would like to put dates on my team's calendar.**

Twice a year. SEP-3398, a Model Context Protocol process proposal accepted on 2026-10-14, sets specification releases six months apart, generally on the last Tuesday of March and the last Tuesday of September. The word "generally" matters for a team calendar: the last-Tuesday pattern is the usual case, and the release managers, the people who coordinate each cycle, confirm the exact date in that cycle's published calendar. Pencil in late March and late September, then replace those entries with the confirmed dates once the calendar for the cycle is out.